Luis, an endpoint administrator at a game studio, is about to push proxy variables to Windows workstations for local Code tab sessions in Claude Desktop (v1.44121.0 or later). These machines have never received Claude Code managed settings, so his file will be the first. He wants to know what could break.

Two things need care. First, on a computer that has no Claude Code managed settings yet, he must also set the `parentSettingsBehavior` key to `"merge"`. That keeps the policy that Desktop passes to sessions in effect.

```json
{
  "parentSettingsBehavior": "merge",
  "env": {
    "NO_PROXY": "localhost,127.0.0.1,::1,.local,git.example.com"
  }
}
```

Second, creating a managed settings file on Windows means developers lose WSL sessions until the administrator allows them. Luis should plan to allow those sessions for the programmers who work in WSL.